`env -u` and `--norc` together keep API credentials out of the environment of shell commands in Anthropic's Python orchestration mode example for the Claude API (`claude-opus-5-6`), which runs its bash tool locally. The `env -u` prefix unsets `ANTHROPIC_API_KEY` and `ANTHROPIC_AUTH_TOKEN`. The `--norc` flag skips `~/.bashrc`, which could export those credentials again. The example builds the prefix and then the argument list for `subprocess.run`:

```python
without_keys = ["env", "-u", "ANTHROPIC_API_KEY", "-u", "ANTHROPIC_AUTH_TOKEN"]
```

```python
[*without_keys, "bash", "--norc", "-c", command],
```